**New to background sessions in Claude Code. One died on startup with a `possibly low memory` note. How do I retry it?**

Begin by freeing up memory on the host machine. Then, in agent view (the research-preview screen you open with `claude agents`), press `Enter` on the session's row, and press `Enter` once more if the footer asks you to. The supervisor, the background service that runs your background sessions, starts a new process for that session. Keep in mind that the full note, `possibly low memory — free some up and retry`, is Claude Code's hypothesis about a silent exit during startup, not a confirmed diagnosis.